About 1.1M subagent tokens went into porting a five-file Python library to TypeScript. The work was divided among three implementers, one diff inspector, one fix agent, one inventory proposer, two skeptic reviewers given separate contexts and disjoint batches, and two bakeoff translators, with translator B confined to a scratch directory outside the repository. The library was toml 0.10.2, and this lineup is the one recorded for Run 1 in the run notes of the Claude Code Migration Kit.